**Q: Strange one. A credential ID we saved last month now gives `404` in the Claude Tag API, and everyone swears they didn't delete it. What else causes that?**

Ask whether someone changed the secret by hand. Once a person replaces a credential's secret in claude.ai, the credential's ID (it starts with `apc_`) returns `404` in the Claude Tag API, even though nobody sent a delete request.

The other everyday cause is a `DELETE` sent twice. The first request removes the resource, and the repeat returns `404` because nothing is left to remove, which makes it harmless to retry. Check the path too: a valid credential ID returns `404` when the Bundle named in the path doesn't hold it. The API is in beta and limited to Claude Enterprise organizations.